**Q: So in the Zoom plugin's co-browsing example, only the support agent can mark up the page and the customer can't. Have I read that correctly?**

Yes. The customer support co-browsing guide in the Zoom plugin, found in anthropics/knowledge-work-plugins, controls this with two options in the settings object that the customer page passes to `ZoomCobrowseSDK.init`, the call that initializes the Zoom Cobrowse SDK. `allowAgentAnnotation` is `true`, which lets the agent highlight fields. `allowCustomerAnnotation` is `false`, so the customer cannot annotate. The guide's full settings object also contains a `piiMask` option for hiding fields, omitted here:

```javascript
const settings = {
  allowAgentAnnotation: true,    // Agent can highlight fields
  allowCustomerAnnotation: false // Customer can't annotate
};
```